# Disabling plugins and mods that block Code Mode

The `/plugin` command is where you disable add-ons that keep Claude Code's experimental Code Mode (JavaScript-driven tool calls) from starting, if you don't want to update. Turn off every mod you installed when the reason is `it doesn't yet work with an installed mod`. Turn off the plugins listed in the message when it reads `it doesn't yet work with the plugin`; one enabled by your organization is for your administrator to switch off. The alternative in either case is an update that meets the mods requirement.